**Claude and evolving moderation policies**

Claude adapts easily when a content moderation policy is changed or extended, and it does so without extensive relabeling of training data. This makes it a better fit than traditional machine learning (ML) for products whose moderation rules are likely to evolve as product or customer needs shift. Once a traditional ML approach has been established, altering it is a laborious, data-intensive undertaking.